# Onboarding checklist: Claude Code on a new machine

When you clone a team repository onto a fresh computer, some Claude Code configuration arrives with the clone and some does not.

**Comes with the clone, if the team committed it**

- [ ] The project's `.claude/` directory. It applies to this project only, and most of its files are intended for git.
- [ ] Subagent definitions in `.claude/agents/*.md`, each describing a specialized subagent with its own prompt and tools, plus persistent subagent memory in `.claude/agent-memory/<name>/`.
- [ ] `.worktreeinclude`, a project-only list of gitignored files to copy into new git worktrees.

**Belongs to the machine**

- [ ] `~/.claude`, or `%USERPROFILE%\.claude` on Windows. Whatever you place there applies to all projects on this machine, including global copies of `agents/` and `agent-memory/`.
- [ ] `~/.claude.json`, which holds app state, account details, UI toggles and your personal MCP servers. If it is absent, starting a session or running a subcommand such as `claude auth status` creates it. Running `--help` or `--version` does not.

**Can override your files**

- [ ] Find out whether your organization deploys managed settings. With some exceptions, they outrank all settings files as well as `--settings` values.
- [ ] Review any alias or launch script for flags such as `--settings` or `--permission-mode`, which override `settings.json` for the session they start.
- [ ] Review the environment variables you set. Some take precedence over the equivalent setting and the behavior varies, so look up each one.